The cold-start-interview skill in the ai-governance-legal plugin (Anthropic's claude-for-legal repository) describes the AI use case registry as "the equivalent of the DPA playbook for AI governance," DPA meaning data processing agreement. According to the skill, most teams have implicit red lines but rarely write them down. When the user has no existing document, Claude is to extract the registry conversationally from examples. It offers scenarios, and the user rates each one as a yes, a conditional yes, or a hard no at their company.